Having heard that the way to request structured replies changed, the maintainer of a carpool organizer is about to rewrite this line for the `anthropic` Python SDK 1.x:

```python
client.messages.parse(..., output_format=Ride)
```

`Ride` is a Pydantic model, so the line needs no edit. A type (a Pydantic model or class) is the one form of `output_format` that 1.x helpers still take, and it works on `parse()`, `stream()`, `tool_runner()` and the non-beta `messages.count_tokens()`. Look at the value to decide: a class name stays, while a dict such as `{"type": "json_schema", ...}` moves to `output_config={"format": {...}}`.

The beta token counter is the exception. `beta.messages.count_tokens()` never took a type, only a dict, and in 1.x it has no `output_format` parameter at all, so its schema goes in `output_config`.